How does a Claude Managed Agents (beta) coordinator learn the way it should divide a request among copies of itself? Plain-language guidance can cover it. The agent is told to spot when a request breaks into sub-questions that do not depend on one another, to assign each to a separate copy as a task that stands alone, and afterwards to check the reports and merge them. That guidance goes in the coordinator's `system` prompt, set in Python on `client.beta.agents.create(...)` next to a `{"type": "self"}` roster.

```python
system="When a request splits into independent sub-questions, delegate each to a copy of yourself, one self-contained task per copy, then verify and combine their reports."
```